**JWT auth for an MCP server in a Claude Code plugin: how?**

Generate the JWT dynamically with a headers helper, a script that prints the request headers as JSON. The plugin-dev toolkit's MCP authentication reference gives this example:

```bash
#!/bin/bash
# generate-jwt.sh

# Generate JWT (using library or API call)
JWT=$(generate-jwt-token)

echo "{\"Authorization\": \"Bearer $JWT\"}"
```

The `generate-jwt-token` line is where the token is produced, whether by a library or an API call. The script then echoes a JSON object whose `Authorization` value is `Bearer` followed by the JWT. The MCP server configuration names the script in `headersHelper`:

```json
{
  "headersHelper": "${CLAUDE_PLUGIN_ROOT}/scripts/generate-jwt.sh"
}
```